In one-shot mode, the Claude Agent SDK for TypeScript can hold a result back for background subagents, which leaves a gap between the end of the turn and the moment the result is released. Release 0.3.239 switched the held result's figures from the turn-end snapshot to the later moment. The fields measured at release time are `total_cost_usd`, `duration_api_ms` and `modelUsage`.